**Can adding examples to a prompt backfire? I thought more samples could only help Claude.**

They can mislead when they are too alike. Few-shot prompting (teaching by example inside the prompt) carries the risk that Claude picks up unintended patterns from samples that don't vary enough. Suppose all your sample product descriptions run exactly two sentences and describe kitchenware: Claude may treat those coincidences as part of what you want.

Guard against this with diversity. Make the samples differ from each other in the traits that are incidental, and include edge cases alongside typical ones, while keeping each close to your real use case. This caution applies to current Claude models, including Claude 4.6 and later and Claude Haiku 4.5.